A platform engineer named Tomasz has finished setting up a trust arrangement in Google Cloud so that Claude can reach his company's data from Slack. He knows the project by its readable ID and is about to type that into Claude's settings.

In Claude Tag's **Connect a Google Cloud identity** dialog, the **Workload identity provider** field needs the project number, not the project ID. The number appears on the project's dashboard in the Google Cloud console. Tomasz enters `//iam.googleapis.com/` followed by the provider's full name as Google reports it:

```text
//iam.googleapis.com/projects/123456789/locations/global/workloadIdentityPools/claude/providers/agents
```

Here `123456789` is the project number, `claude` is the workload identity pool and `agents` is the provider. He copies the name carefully, because Claude Tag stores the value exactly as typed and uses it as the audience of the identity token that Claude exchanges at the pool.